**Q: I keep seeing Claude Academy mentioned. What is it, and has Anthropic explained why it exists?**

Claude Academy is Anthropic's set of educational tools for learning how to use AI effectively. On August 20, 2026, Anthropic published a post titled "Anthropic's approach to teaching and learning AI," which explained why the company was launching Claude Academy and how its own approach to teaching and learning influenced the way the Academy was developed. In that post, Anthropic presented Claude Academy as its way of designing AI instruction and scaling it to millions of learners worldwide.